While writing a runbook for a fitness app company's on-call staff, a developer needs to state which screening settings stick immediately and which need a button press. On the settings page for Inference hooks, the Claude Enterprise feature that gates Claude on verdicts from an organization's AI security server, saving works in several ways.

Each check switch, such as **Check files** (beta), asks for confirmation and then saves on its own. **Mode** and **Files over the limit** save the moment an option is picked. A new **Prompt verdict timeout (ms)** is stored only after a click on **Save changes**. For **File verdict timeout (ms)** and **Largest file size (MB)**, either **Save changes** or the Enter key works, and **Discard** throws the edit away.

The runbook should warn that picking a different **Mode** is already a saved change.